**Q: I already run `claude plugin validate` and have a skill-creator `evals/evals.json`. Doesn't that make `claude plugin eval` redundant, or can it at least reuse my file?**

Neither, because the three tools do different jobs in Claude Code. `claude plugin validate` looks at a plugin's files for syntax and schema errors, so it says nothing about behavior. `claude plugin eval` tests behavior by running the plugin against prompts and grading what Claude produces. The skill-creator plugin performs a similar comparison, but it is meant for iterating on a single skill inside a Claude Code conversation, and it stores cases in its own `evals/evals.json` format. The formats aren't interchangeable: `claude plugin eval` doesn't read skill-creator's case files, and skill-creator doesn't read those of `claude plugin eval`.